**`ENABLE_TOOL_SEARCH` unset or `true`**

`ENABLE_TOOL_SEARCH` is the environment variable that controls tool search, the on-demand loading of tool definitions, in the Claude Agent SDK. Tool search is on by default, so leaving the variable unset and setting it to `true` both enable it. Either way, the SDK falls back to loading definitions upfront on models earlier than Opus 4 and Sonnet 4, on Google Cloud Agent Platform models earlier than Claude Opus 4.5, Sonnet 4.5 and Haiku 4.5, and on Microsoft Foundry deployments hosted on Azure. No value of the variable overrides upfront loading for models on the SDK's unsupported-model list.